**A backup model that knows nothing of the first call**

A wildlife rescue center runs an animal-care assistant on claude-opus-5-5. When a question is refused, a home-made wrapper sends it to another model as a brand-new call, with no link to the attempt that failed.

Claude Platform covers this case with fallback credit, a beta feature. Send the beta header `fallback-credit-2026-07-01` on the request that might be refused. A qualifying refusal returns a token in `stop_details.fallback_credit_token`. The wrapper then sends a retry to a fallback model, again with the beta, and passes the token so that the retry redeems it. A `null` token means there is nothing to redeem.

The beta is available on the Claude API, Claude Platform on AWS, Microsoft Foundry, Amazon Bedrock (bedrock-runtime included), and both the Anthropic managed and Google managed forms of Claude Models on Google Cloud.